**Q: Is there a built-in way to get a second model to take over when Claude declines something? Or is that all on my side?**

It's built in. Server-side fallback makes the Claude API retry a refused request on another model and hand you back one response, so your code makes one call instead of catching the refusal and sending a second request. The feature is in beta, and you turn it on with the beta header `server-side-fallback-2026-07-01`. It is offered in beta on two platforms: the Claude API and Claude Models on Google Cloud (Anthropic managed). If you deploy on either of those, you can use it; confirm too that your model is one the feature supports.